**Q: Is there any way to read or change my organization's compliance settings from Rust code?**

Yes. The Anthropic Rust SDK exposes them through `client.beta().organization().compliance_settings()`, a resource in the beta namespace with two methods.

Reading the settings is `retrieve(ComplianceSettingRetrieveParams)`, which sends `GET /v1/organizations/compliance_settings`. Changing them is `update(ComplianceSettingUpdateParams)`, which sends `POST /v1/organizations/compliance_settings`. Awaiting either call returns the same type, `BetaComplianceSettings`.

Both methods use the identical path, with no ID segment in it, and differ only in the HTTP verb. Watch the spelling when you type the names: the parameter types use the singular `ComplianceSetting`, while the accessor `compliance_settings()` and the returned `BetaComplianceSettings` are plural.